# Worked example: scripting a plugin rollout with Claude Code 2.1.268

A platform engineer wants a script that manages Claude Code plugins on a set of machines and reads the results programmatically. Claude Code 2.1.268, dated September 10, 2026, supplied the pieces.

**Machine-readable output.** The release added `--json` to five plugin subcommands: `claude plugin install`, `uninstall`, `update`, `enable` and `disable`. The script passes the flag to whichever one it calls, then inspects the overall state:

```bash
claude plugin list --json
claude auth status --json
```

Each row from the first command gained `errorDetails` and `noteDetails` in this version, so the script can print those fields per plugin. The second command's output gained `configDirectory`, which the script records in its log.

**No extra reload step for people.** The engineer's written instructions for interactive users used to end with "run `/reload-plugins`". That line can go: from 2.1.268, installing, enabling or disabling a plugin in `/plugin` took effect when the menu was closed. Colleagues in VS Code needed no restart either, because the Manage plugins dialog began applying installs, enables, disables and uninstalls to open sessions.

**Cleanup on runner machines.** Some of the machines run `claude self-hosted-runner`. The engineer adds the option that arrived in the same release:

```bash
claude self-hosted-runner --remove-session-state
```

It removed a session's own directories beneath `<base-dir>/_sessions/` once that session ended. It has to be written out explicitly, since its default was off.